A genealogy site tested several Claude models with the same census-lookup function and the same question about a great-grandmother. One model, Claude Opus 4.7, stood out with a noticeably larger request, and the developer went hunting for a bug.

The automatic tool use system prompt explains such a gap. The Claude API adds this prompt to any request that uses `tools`, and its size varies by model. Claude Opus 4.7 has the largest one in Anthropic's pricing table: 675 tokens when `tool_choice` is `auto` or `none`, and 804 tokens when it is `any` or `tool`. Claude Opus 4.8 uses 290 and 410 for the same settings, so the `auto` difference alone is 385 tokens per request. These counts assume at least one tool and are added to normal input and output tokens, so the site's cost model for Claude Opus 4.7 should include 675 or 804 accordingly.